**Q: I figured hitting `max_turns` would just end my `async for` loop quietly. Instead my Python Claude Agent SDK script blew up with an exception. Bug?**

That's expected behavior. A single-shot `query()` call raises an exception after it yields an error result, and reaching the `max_turns` limit is one such case. Wrap the loop in `try`/`except`:

```python
try:
    async for message in query(
        prompt=prompt,
        options=ClaudeAgentOptions(max_turns=20, permission_mode="acceptEdits"),
    ):
        ...
except Exception as error:
    print(f"Session ended with an error: {error}")
```

The order matters: the error result is yielded through the stream first, and the exception follows. The TypeScript Agent SDK does the same thing, throwing after an error result such as hitting `maxTurns`, so use `try`/`catch` there.